`fallback_credit_token` can't be sent on a Claude Messages API request that turns on `resumption`, the setting for Resumable Messages. The exclusion shows up in responses too. When such a request is refused, both fields of the fallback credit beta are empty:

```json
"fallback_credit_token": null,
"fallback_has_prefill_claim": null
```

The savings remain reachable by another route: for Resumable Messages, retrying on another model with the resumption token gives the same credit.